To analyze how a decision affects budget, burn rate and runway, the chief of staff agent example in the Claude Agent SDK recipes of anthropics/claude-cookbooks defines a custom slash command. Its front matter describes the job as "Analyze the financial impact of a decision on budget, burn rate, and runway" and gives the command the name `budget-impact`. The definition is stored at `claude_agent_sdk/chief_of_staff_agent/.claude/commands/budget-impact.md`.